**`ant apply` for Managed Agents configuration**

`ant apply` is the CLI command that syncs version-controlled files defining agents and environments to Claude Managed Agents (beta). It is the recommended route for most users. The Managed Agents REST endpoints sit underneath: they are the API that both the CLI and the SDKs drive, so the command and the SDK methods work against the same interface.

```
ant apply
```